`ARCHIVED_BALANCES` is the `exportFormat` of the TRES Finance report named Asset Balances - Archives. The tres-report-create skill in the TRES Finance plugin for Claude Code says it is triggered through the `organizationBalance` query and needs a commit snapshot that already exists for the target date. Where no such snapshot exists, the report stays pending. For arbitrary dates the skill prefers `HISTORICAL_BALANCE`, also called Time Capsule.